# Troubleshooting: an MCP tool's `_meta.ui` arrives with only `visibility`

**Applies to:** TypeScript Agent SDK v0.3.280 or later, for applications that read `_meta` on the `tools` entries of `McpServerStatus`, the type that reports the status of a Model Context Protocol (MCP) server.

**Symptom.** The server declares `ui.resourceUri` for a tool, but the application receives something like this:

```json
{ "ui": { "visibility": ["model", "app"] } }
```

**Cause.** The `ui` object that the server sent failed one of Claude Code's checks. After a failure, the application gets at most a `ui` whose single member is a `visibility` array with the `"model"` and `"app"` entries the server listed.

**Fix.** Look at the `_meta` in the server's `tools/list` response and test `ui` against all three conditions:

1. `resourceUri` is absent or is a string beginning with `ui://`.
2. `visibility` is absent or lists only `"model"` and `"app"`.
3. The whole object, serialized as JSON, is at most 4,096 characters.

Once all three pass, `ui` is delivered unchanged, including members other than `resourceUri` and `visibility`.

**Related symptoms**

* *`ui/resourceUri` is missing.* This older top-level spelling of `ui.resourceUri` gets through only as a string that starts with `ui://` and has at most 4,096 characters. Claude Code drops anything else.
* *One tool has no `_meta`.* The entry has none when neither a `ui` member nor a `ui/resourceUri` string is left to send.
* *No tool has `_meta`.* Check the `capabilities` array of the `system` message with subtype `init`. Claude Code sends `_meta` only when it lists `mcp_tool_ui_meta_v1`, which you don't turn on yourself.
* *A custom key is missing.* Claude Code withholds every `_meta` key except `ui` and `ui/resourceUri`.